Ravi trains models on a Linux GPU machine where the administrator stops Claude after an hour with no one connected. His plan is to have Claude launch the training under `nohup` or inside `tmux` so that it survives the night.

That plan isn't reliable. In a Claude Desktop SSH remote session, a remote server on the host runs the Claude Code engines. When the time limit for no connection is reached, the remote server stops and ends its engines and nearly all of what they started, such as a `tmux` server or a `nohup` job. The limit doesn't end Claude Desktop's terminal tabs or what the user started from a login outside Claude Desktop. To keep the training out of the limit's reach, Ravi starts it himself from a separate SSH login or a Claude Desktop terminal tab.